The Entra application behind the Claude for Government Microsoft 365 connector for Claude Desktop is single-tenant and starts out with no redirect URI, because those are added afterward on its **Authentication** page. To create it, an administrator opens **App registrations** in the Microsoft Entra admin center, selects **+ New registration**, and sets **Supported account types** to **Single tenant only - {your organization}**. In an older portal, the equivalent label reads **Accounts in this organizational directory only (Single tenant)**.